# Troubleshooting: a member signs in, but Claude Desktop shows no models

**Applies to:** organizations in Claude for Government.

**Symptom.** A member of your organization gets through sign-in without trouble, yet Claude Desktop offers no models to choose from.

**Likely cause.** The member's seat tier is Unassigned. A seat tier determines which models a person can use and how much. An Unassigned member is still allowed to sign in, which is why the problem only shows up inside the app.

**How to confirm it.** As an owner, open the organization's admin view in the web portal. **Readiness**, under **Settings**, lists what still blocks members. Even when every required step is done, an optional item such as **Assign seat tiers to members** can remain, and **Open Users** takes you from there to the member list. The **Users** page shows each person's role, seat tier, last login, and usage against the five-hour and seven-day limits. Look for Unassigned in the member's row.

**Fix.** Pick a tier from the member's **Seat tier** dropdown. The assignment takes effect immediately, but the models appear only the next time the member starts Claude Desktop, so ask them to start it again.

**What will not help.** Promoting the member to Owner does not add models. A role controls what someone can manage, and model access never comes from it.

**If the fix does not last.** Check whether directory sync (SCIM provisioning) is connected. While it is, the directory is the source of truth, and a seat tier or role chosen by hand can be overwritten. Make the lasting change to the group in your identity provider or in the organization's group mappings.